Elena, a data engineer, is about to walk to a meeting and wants one particular SSH session from the Claude Desktop Code tab to be reachable on her tablet. She can't remember whether she set that up this morning.

Remote Control is what makes a local or SSH session appear at claude.ai/code and in the Claude apps on devices signed in to her claude.ai account. To learn its state, she opens the session details panel and looks at the **Remote Control** switch in the **Environment** card, which shows whether the session is connected.

It is off, and she has two ways to change that for this session. She can flip its **Remote Control** switch, or type this in its prompt box:

```
/remote-control
```